Months ago, Mei Lin added an extra beta flag to the Terraform definition of her architecture firm's Anthropic storage bucket. Today the API no longer accepts that flag, and she needs to remove it without rebuilding the storage.

The setting involved is `betas`, an optional list of strings on the `anthropic_beta_external_storage` resource in the Anthropic Terraform provider, itself in public beta. The resource always sends `efs-2026-10-01` in the `anthropic-beta` header. Values in `betas` are sent in addition to that one and to the provider's own `betas`. Changing only this list updates the resource in place, so nothing is replaced. When the API stops accepting a value, Mei Lin corrects the list and runs:

```
terraform apply -refresh=false
```

She doesn't need to list `efs-2026-10-01` herself, since it is always sent.